**I dropped our review plugin into org-plugins and it shows up fine in the Claude tab, but when I open a Code session its slash commands aren't there. Did I break something?**

Nothing is broken. In Claude Desktop on 3P, plugins in the system-wide `org-plugins/` directory (the folder administrators copy organization plugins into) are available in the Claude tab. Code sessions don't load the skills, commands, sub-agents, or hooks of plugins from that directory, which is why your slash commands are missing there.

If the plugin has to work in Code sessions, distribute it through a plugin marketplace rather than through `org-plugins/`.